**Q: Which tool names in the Webflow plugin for Claude mention components, elements, styles or pages? I need the exact identifiers.**

Among the 24 tools listed for the Webflow plugin for Claude, these ten have names that refer to components, elements, whtml, styles, variables, fonts, pages or assets:

- `data_component_builder`
- `data_component_tool`
- `data_element_builder`
- `data_element_tool`
- `data_whtml_builder`
- `data_style_tool`
- `data_variable_tool`
- `data_fonts_tool`
- `data_pages_tool`
- `data_assets_tool`

All ten begin with `data_`. Three end in `_builder` and the other seven end in `_tool`. Components and elements each appear twice, once with each ending, so `data_component_builder` and `data_component_tool` are separate entries, as are `data_element_builder` and `data_element_tool`.